Getting `404` on each attempt to manage webhook endpoints for a Claude API organization can mean the feature is off for that organization. If customer-owned storage is all it has, the next step is asking the Anthropic account team for access. Being able to use customer-managed encryption keys grants access, unless HIPAA readiness is enabled: that case is checked first and excludes the organization regardless. The gated feature is organization webhooks, which is in beta.